**Q: Should my first experiment for a sluggish Claude integration be swapping models? It seems like the biggest knob.**

By default it belongs near the end. Unless your own priorities set a different order, test Claude API latency levers according to what they risk:

1. **Request and display settings** (caching, streaming, thinking display), which aim to shorten the wait, or its visible part, without changing what the model can do.
2. **Loop and output changes** (input tokens, the agent loop, output tokens), which alter what the model sees or writes.
3. **Tradeoffs** (fast mode, effort, model choice, thinking off, limits on the longest task), which give up dollars, capability or answers in return for seconds.

Model choice is in the third group. All three groups need an eval.